**Identifying fields of a `compliance_review_case` object**

Each object in `data` from the Claude API's beta List Review Cases endpoint (`GET /v1/compliance/review/cases`) has `type` fixed at `compliance_review_case`. Its `id` is unique and has the form `rvc_...`. `organization_id` is the UUID of the organization that sent the flagged messages and owns the case. `workspace_id`, of the form `wrkspc_...`, names the sending workspace; it is null when the messages have no workspace and can be null for the default workspace.

```json
{
  "type": "compliance_review_case",
  "id": "rvc_...",
  "organization_id": "organization_id",
  "workspace_id": "wrkspc_..."
}
```